**Q: I've built with video SDKs for years and usually wire everything by hand. What is Zoom's React wrapper supposed to give me?**

The React hooks reference in the Zoom plugin, a Claude plugin for planning, building and debugging Zoom integrations, lists five key benefits of `@zoom/videosdk-react`. Under "Simplified State" it names automatic participant state management. "Reference Stability" means the hooks maintain stable references. "TypeScript Support" means full type definitions are included. "Flexible" refers to using the package alongside the core SDK, `@zoom/videosdk`. "Customizable" means the components accept standard React props, and the reference's own examples pass `style` and `className` to the container components.